**Q: I've been coloring my SDK wrappers amber in a Playground plugin code map, since I assumed they count as server code. Does that match the template?**

No, SDK wrappers have a layer and a color of their own. The code-map template in Anthropic's Playground plugin guides interactive diagrams of a codebase's architecture, and its light-theme palette gives each layer a fill for its nodes (the rounded rectangles that represent components). Core libraries and SDK wrappers belong to the SDK/Core layer, whose node fill is #f3e8ff, labeled purple-100. Amber, specifically #fef3c7 (amber-100), is the fill for the Server/API layer, which covers Express routes, middleware and handlers. To follow the template, switch the wrappers to #f3e8ff.